Workspaces on Claude Platform organize API usage inside one organization, and a common use is environment separation. An organization creates three of them. The Development workspace serves testing and experimentation and has lower rate limits. Staging handles pre-production testing under limits that resemble production. The Production workspace carries live traffic, with full rate limits and monitoring. Rate limits here mean caps on requests per minute, input tokens per minute or output tokens per minute.